**Q: I run a lot of Managed Agents sessions on Amazon Bedrock and want to record tokens, cost and run time as I archive each one. Is that in the response?**

Yes, the example response from the beta Amazon Bedrock Archive Session endpoint shows those figures under `usage` and `stats`.

- **Tokens:** `usage` has `input_tokens`, `output_tokens`, `cache_read_input_tokens` and `cache_creation`, which splits into `ephemeral_1h_input_tokens` and `ephemeral_5m_input_tokens`.
- **Cost:** `usage.list_cost` has `amount` and `currency`. The amount is a string, not a number, as in `{"amount": "2500", "currency": "USD"}`.
- **Server tools:** `usage.server_tool_use` has `web_fetch_requests` and `web_search_requests`.
- **Time:** `usage` has `active_seconds`, while `stats` has both `active_seconds` and `duration_seconds`.

In that example, `duration_seconds` appears only under `stats`.